**We run production systems, so I'm curious: was Delivery Hero only adding build capacity to its Herogen agent, with nothing on the operations side?**

It was working on both. The Claude customer story on Delivery Hero reported that the team was investing in agent-driven operations and safer rollouts while also expanding what Herogen, the company's autonomous software delivery agent, can build. The reason came from Rodrigue Schäfer, Delivery Hero's Vice President of Platform, who saw faster agentic development moving the constraint downstream to production. By his arithmetic, five times more production changes would mean five times more incidents if the change failure rate stayed the same.